**How to roll back a Claude Code group configuration**

On a Claude for Enterprise plan, server-managed settings (Claude Code settings that an Owner edits on claude.ai and that clients fetch from Anthropic's servers) can be split into group configurations plus a catch-all for members who match no group configuration. Each of these has a version menu.

1. In the claude.ai console, go to **Organization settings > Claude Code > Managed settings** and open the group configuration or the catch-all.
2. Select the **Advanced** tab.
3. Open the version menu beside `settings.json`. Choose a version by when it was saved and who saved it, and read its settings. A person who has left your organization appears as **Unknown organization member**.
4. Click **Restore this version**. The chosen settings are saved as the newest version.

Members who receive that configuration get the restored settings within about an hour. Keys that apply only at the next launch are the exception and wait for Claude Code to start again.

A different route is needed when the settings you want date from the time the group used the organization-wide configuration. Open the organization-wide configuration at `https://claude.ai/admin-settings/claude-code/managed-settings/org-wide`, pick an older version from that page's own version menu if the current one isn't what you need, and copy the settings into the group's configuration. Take care with the button on that page: clicking **Restore this version** there changes the organization-wide configuration.

Deletion is final. Once you delete a group configuration or the catch-all, you can't restore it, so copy its settings before you delete.